Someone who wants to make and look after AI-powered whiteboards in Zoom while working in Claude can do both from the Claude side. The Claude marketplace carries a plugin for this purpose, which covers creating new Zoom whiteboards as well as managing them directly from Claude. That plugin is called Zoom Whiteboard for Claude, and its page sits among the marketplace's plugins at claude.com/marketplace/plugins/zoom-whiteboard-for-claude.